A solo consultant, Kwame, wants test inputs for a prompt he runs through the Claude API. After typing four of them he runs out of ideas and wonders whether writing them all himself is the only legitimate way.

It is one of two ways. An evaluation dataset, meaning the inputs fed into a prompt to see how well it performs, can be written by hand or generated automatically by Claude. Claude Academy's "Building with the Claude API" course names both options and demonstrates the second.

By hand, Kwame types JSON objects that each have a `"task"` property into an array. For automatic generation, the course writes a Python function, `generate_dataset()`, that sends Claude a prompt describing the dataset and showing the desired format. The function parses the reply with `json.loads` and returns the list of tasks.